**My mental model of Claude Managed Agents is "the whole agent lives in a container, loop included." Is that accurate?**

Only half of it is. In Managed Agents (beta), each session does get its own container, but that container is the workspace for tool execution. When the agent runs a bash command, performs a file operation or executes code, the work happens there.

The agent loop is not in the container. It runs on Anthropic's orchestration layer. Take a session that is asked to fix a failing script: the loop that drives the task runs on the orchestration layer, while the shell commands and file edits that the task requires are carried out in that session's container.